**What the Ankra plugin adds to Claude**

The Ankra plugin for Claude, a Kubernetes plugin in the Claude marketplace, adds two kinds of things beyond its connection to the hosted Ankra MCP server. Its agent skills cover clusters, stacks and Helm addons, GitOps, CI/CD, secrets, observability, security and troubleshooting. Its slash commands, typed with a leading `/`, include ones to stand up a cluster, ship a service and triage a failure.